**What should my async tools client persist so that it survives a restart or a lost stream? I've been keeping a dictionary in memory.**

Memory disappears with the process, so move to storage that outlives the client. For Claude Managed Agents (beta) sessions with async tools, which let the agent work while your tools run, write down two things: each call's ID before you start the call, and each call's result before you send it. Then reconnect to the session whenever the event stream ends.

Plan for that to happen in two ways. The stream can simply drop, and the server can also end it, with no error, after several minutes pass without an event. An error handler alone won't catch the second case.